To answer a question or add a feature in a Bubble app, Claude is given more than the user's typed message. Bubble's backend adds context on the app's elements, data schemas and logic, and supplies extensive instructions about the platform's visual development language along with Bubble-specific tools for modifying apps. Users see this as a chat window in the editor, named the Bubble AI Agent.